Work that spans a frontend repository and a backend repository fits in one Claude Managed Agents (beta) session. Each repository is described separately, with its GitHub URL, the path to mount it at and a token. With the PHP SDK, the descriptions are `github_repository` arrays placed side by side in the session's `resources` argument.

```php
$session = $client->beta->sessions->create(
    agent: $agent->id,
    environmentID: $environment->id,
    asyncTools: ['type' => 'enabled'],
    vaultIDs: [$vault->id],
    resources: [
        ['type' => 'github_repository', 'url' => 'https://github.com/org/frontend',
         'mount_path' => '/workspace/frontend', 'authorization_token' => 'ghp_your_github_token'],
        ['type' => 'github_repository', 'url' => 'https://github.com/org/backend',
         'mount_path' => '/workspace/backend', 'authorization_token' => 'ghp_your_github_token'],
    ],
);
```